**A teammate's script listed all our Claude files and read their metadata yesterday. Why is none of that in the Activity Feed?**

Listing files and retrieving file metadata are not recorded. The Activity Feed, part of the Compliance API, logs three Files API operations when they come from the Claude Console, a CLI sign-in or a Developer API key:

- Upload, `POST /v1/files`, appears as `platform_file_uploaded`.
- Content download, `GET /v1/files/{file_id}/content`, appears as `platform_file_content_downloaded`.
- Deletion, `DELETE /v1/files/{file_id}`, appears as `platform_file_deleted`.

Your teammate's script made none of those calls, so the feed has no entry for it. Even the three logged operations are recorded only while your organization's Compliance API is on.